A developer-tools vendor runs Claude on Amazon Bedrock and wants Enterprise Frontier Safeguards for one of its AWS accounts. An admin has Anthropic's Verification Portal open at **Linked accounts** and is ready to begin connecting that account.

The admin should stop there. Linking an AWS account lets Anthropic tie the user profile IDs on its requests, which identify end customers, to the vendor's user profiles, and the usual starting point is the portal. When the goal is Enterprise Frontier Safeguards or zero data retention (ZDR) for an AWS account, the link always has to be started from AWS instead. The Anthropic account team explains how to do that.

Asking before clicking matters because the vendor can't unlink an account itself. Its next step is a message to the account team naming the AWS account and the access it wants.